**Q: Quick check: zero data retention and Claude Managed Agents memory stores. Eligible? And does self-hosting change the answer?**

Memory stores, the beta feature that lets an agent keep information across sessions, are not eligible for zero data retention (ZDR). There is a single exception: self-hosted Managed Agents under Legacy ZDR. Self-hosting matters only in that combination.

Sessions themselves are stateful resources. A session's transcript persists until you delete it, so ending a session does not remove it.

If you are looking at self-hosting, note a platform limit too: on Claude Platform on AWS and on Claude Models on Google Cloud (Anthropic managed), sessions on self-hosted environments can't use memory stores at all.